**`requireBearerAuth` (MCP TypeScript SDK)**

`requireBearerAuth` comes from `@modelcontextprotocol/express` in the Model Context Protocol (MCP) TypeScript SDK. It runs your verifier, the function you write to validate access tokens, on every request. A missing or invalid token receives a `401` challenge, and a token without a required scope receives a `403` challenge. The authorization example for protocol version 2026-07-28 passes four options:

```typescript
const requireAuth = requireBearerAuth({
  verifier: { verifyAccessToken },
  requiredScopes: ["mcp:tools"],
  expectedResource: MCP_SERVER_URL,
  resourceMetadataUrl: getOAuthProtectedResourceMetadataUrl(MCP_SERVER_URL),
});
```